When `/login` rejects the address of a Claude apps gateway running on GKE, the Ingress class is a cause to check. `/login` applies a private-network check, and a public forwarding-rule address fails it. An external GKE Ingress of class `gce` produces exactly that kind of address, so the Google Cloud example deployment uses the internal class, `gce-internal`. On Cloud Run, the counterpart is an internal Application Load Balancer, which you create yourself even though the example's gateway configuration expects it. On either platform, supplying this HTTPS front end is your job.